Kofi runs two Claude Code sessions, one for a backend API and one for its client library, and the backend session sends updates to the other. The client session holds a long conversation and has sat untouched all afternoon, yet it keeps using up his plan limits.

Cross-session messages explain it. Claude Code delivers a message from another of the user's sessions as a new turn when the receiving session sits idle. Claude reads the full context each time, so even a brief update draws usage for the entire conversation in the receiving session.

To stop these deliveries, Kofi can set `crossSessionInbound` to `hold`. With that value, Claude Code holds inbound messages instead of delivering them.